`scope` is the required attribute of the Anthropic Terraform provider's `anthropic_beta_spend_limit` resource that says what a spend limit applies to. The allowed scope depends on the organization type. Claude Enterprise organizations set `user` limits, and Claude Console organizations set `organization` and `workspace` limits. Any other combination returns 400. Setting `organization` and `workspace` limits through the API is in an early access preview; to request access, contact your Anthropic account team.